**Which Composer package is the Claude Agent SDK?**

*Searched around and can't find it. What do I `composer require` to get the Agent SDK for PHP?*

There's nothing to install, because the Agent SDK is not available for PHP. The official Anthropic PHP SDK, `anthropic-ai/sdk`, does include two helpers that may cover part of what you're after. The first is a tool runner, currently in beta, called as `$client->beta->messages->toolRunner()`; it is the alternative to a manual tool loop. The second is structured output support through `StructuredOutputModel` classes.

Check which client you use before relying on them. Through at least SDK 1.22.0, neither helper works with `MantleClient` (Amazon Bedrock) or `Foundry\Client` (Microsoft Foundry). Those two clients call for the manual tool loop and a raw schema.